`user.tool_result` is a Claude Managed Agents (beta) user event meant only for sessions that have a `self_hosted` environment. In such sessions your integration is responsible for providing the results of `agent_toolset` calls, and this event is how they are delivered. The SDK helpers and the CLI handle this automatically, so an integration built on them does not supply the results by hand.